An end-to-end review of a LinkedIn Campaign Manager account, with conversion tracking examined before anything else, is one of the jobs handled by the Claude marketplace plugin LinkedIn Ads Skills by PaidSync.ai. The review also takes in bid strategy, Audience Network and Audience Expansion, targeting and audience size, and campaign groups and their objectives. According to the listing, the skill that performs this audit is `linkedin-account-audit`.